**Q: I use the Claude Desktop app on a Mac and can't find anything saying HIPAA is on for us. Where is it supposed to show up?**

Look in the title bar. Once the HIPAA configuration has been applied to your Claude Enterprise organization, reload Claude Desktop or sign in again, then confirm that the title bar shows a **HIPAA configured** label. On a Mac, you need to open the sidebar to see it, which may be why you missed it.

The label is part of a check for local sessions only, meaning sessions that run on your computer rather than in the cloud. It appears the same way under the earlier (local mode) HIPAA configuration and under the unified one, so it doesn't reveal which of the two your organization has.